Players of a city-building game chat with an in-game advisor whose prompt always opens with the same lore and rules. It runs on Claude Sonnet 5. The developer compared input and output prices with Claude Sonnet 5.5 and Claude Sonnet 5.6, saw identical numbers, and concluded that the three cost the same.

Four of the five rates do match. Per million tokens (MTok), all three charge $2 for base input, $10 for output, $2.50 for writing a prompt prefix to the 5-minute prompt cache and $4 for writing it to the 1-hour cache.

The fifth rate, for cache hits and refreshes, splits them. Claude Sonnet 5 uses the 0.1x multiplier on base input, or $0.20 / MTok. Claude Sonnet 5.5 and Claude Sonnet 5.6 use 0.05x, or $0.10 / MTok. For 300 million cached tokens read, that is $60 against $30.